**Q: I gave Claude some tools. Who decides whether they get called, and can I stop several calls arriving at once?**

You control this with `tool_choice` in the Claude API's beta Messages API (`POST /v1/messages`). It sets how the model uses the tools you provide: the model can use a specific tool, use any available tool, decide by itself, or not use tools at all.

To let the model decide whether to use tools, set the type to `auto`. That option accepts an optional boolean, `disable_parallel_tool_use`, which defaults to `false`. With `auto`, setting it to `true` limits the output to at most one tool use:

```json
{
  "tool_choice": {
    "type": "auto",
    "disable_parallel_tool_use": true
  }
}
```

To disallow tools entirely, send `{"type": "none"}`.